**I've been wiring up microcontroller projects for years, mostly on ESP32 and Raspberry Pi boards. A friend pointed me to the Circuit Diagram Maker plugin for Claude, and my understanding is that it's meant for boards like mine as well as beginner battery circuits. Have I got that right?**

Yes. The plugin includes a component called circuit-diagram-maker, and its description in the Claude marketplace listing names Arduino, ESP32 and Raspberry Pi circuits among its examples. Simpler cases appear there too: a battery with a switch and an LED, and resistors in series and in parallel. The component is described as for use when someone wants a circuit diagram, a schematic or a wiring diagram drawn. According to the listing, the drawing that Claude produces is not tested or checked for safety.